The gap a buyer most needs to see in a supplier's bid is a quantity the quote package asked about and the supplier left unpriced. For that reason such a quantity break remains on the supplier bid record, with nulls in place of the missing figures, instead of being left off. This handling is part of bid ingestion, step 11 of the supplier-quote-request skill in the Claude for Manufacturing plugin.